**My loop grabs the first `tool_use` block and replies. Good enough for browser use?**

*That pattern has worked in my simple Claude API demos so far.*

It will break. With the browser use tool (`browser_toolset_20260801`), Claude often issues several calls in one turn, for example a `left_click`, a `type` and a `screenshot`. If you handle the calls yourself, execute them in the order given and return one `tool_result` per call in the next `user` message, each echoing `"toolset_name": "browser"`. Leave any call unanswered and the next request is rejected. This holds after a failure too: you stop running actions, but every later call still gets an error result. In Python and TypeScript, the SDK's browser toolset class (beta) lets the tool runner drive this instead.